Should a rule that lets Claude read a seed supplier's catalog spell out that it is for reading only? A garden center chain's developer wonders this while drafting one rule to permit the supplier and another to shut out a defunct wholesaler. In the Claude Tag API, a beta for Claude Enterprise organizations, both are domain entries, and the `methods` list in `match` has a default that depends on the entry's kind.

Left out of a new allow entry, `methods` becomes `GET`, `HEAD` and `OPTIONS`, which suits the catalog. Left out of a new block entry, it becomes every method, which suits the wholesaler. Neither draft needs the field.

If Claude later has to place orders, the allow entry can list values from the seven accepted ones: `GET`, `HEAD`, `POST`, `PUT`, `PATCH`, `DELETE` and `OPTIONS`. Sending `"methods": null` matches every method.